Claude Code mods are not sandboxed. A mod, which is a small TypeScript function that changes how Claude Code works, runs with the same access to the user's machine as Claude Code itself. Anthropic's advice at the October 1, 2026 launch was to install mods only from sources the user trusts, the same way one would install any code on a computer.